The Zoom Mail Labels endpoints manage labels in a mailbox, and the Zoom plugin in Anthropic's knowledge-work-plugins repository lists their granular OAuth scopes. Creating a label uses `email:write:label`, getting one uses `email:read:label`, listing labels uses `email:read:list_labels`, and deleting one uses `email:delete:label`. Updating a label and patching a label are separate endpoints that share `email:update:label`. The reference also gives each scope with an `:admin` suffix, such as `email:update:label:admin`.